**Identifying the answering model under server-side fallback**

Server-side fallback, when used with a streamed Claude API response, allows another model to take over during the response. For that reason the identity of the model that answered becomes something worth determining, and an application is able to find it out. Claude Platform's example "Streaming a response with server-side fallback" includes finding the model that answered, alongside showing text as it streams and marking the takeover point.